**Worked example: running and observing auto mode in Claude Code 2.1.302**

Suppose a developer runs `claude -p` on a third-party provider, wants auto mode, and collects OpenTelemetry events. Auto mode is the Claude Code permission mode in which a classifier checks tool calls.

**Step 1: confirm the starting mode.** The developer's command names no permission mode. Version 2.1.302 changed such `claude -p` and Agent SDK sessions to start in `default` mode on third-party providers, and also when telemetry is off or the install is fresh. The developer therefore adds `--permission-mode auto`, which keeps auto mode.

**Step 2: consider the classifier's model.** `CLAUDE_CODE_AUTO_MODE_MODEL`, added in 2.1.302, chooses the model used by the client-side classifier. If the session uses server-side auto mode, the variable does not change that model.

**Step 3: separate classifier decisions from permission rules.** Version 2.1.301 added `classifier_verdict` and `permission_mode` to OpenTelemetry `tool_decision` events for exactly this distinction. A third field, `classifier_category`, names the built-in rule that a classifier block matched, and it is included when `OTEL_LOG_TOOL_DETAILS=1`. The command with both adjustments is:

```bash
OTEL_LOG_TOOL_DETAILS=1 claude -p --permission-mode auto
```

**Step 4: know what a long conversation does.** With the server-side classifier, a conversation could become too long for the safety check, and every checked tool call was then denied. From 2.1.302, Claude Code compacts the conversation in that situation, condensing it instead of denying those calls.